`tunnel.tokenVersion` is the Helm value you change to restart the pods of a Claude Enterprise MCP tunnel when a secrets tool writes the connect token into the Secret. In this setup the Secret stays the same. Have the tool write the new token, confirm the Secret holds it, set `tunnel.tokenVersion` to any new value, and apply the change. The switch is done once no old pod is left and every new pod is Ready.